A Workload Identity Federation token is treated like an API key in two respects: rate limits and usage attribution. This short-lived Anthropic access token, which a workload receives in exchange for a JWT from its identity provider, is scoped to one workspace. Its Claude API requests follow the rate limits of that workspace, and its usage is attributed to that workspace as well.